A backend engineer named Tobias is writing a small wrapper function for his logistics company. It should remove one attached item from a Managed Agents session, and he is deciding what arguments the function needs. His first draft accepts only the item's ID.

That draft is one argument short. The Claude API's beta Delete Session Resource endpoint takes two path parameters, `session_id` and `resource_id`, and both are strings. They go into the URL itself:

```bash
curl https://api.anthropic.com/v1/sessions/$SESSION_ID/resources/$RESOURCE_ID \
    -X DELETE \
    -H 'anthropic-version: 2026-10-21' \
    -H 'anthropic-beta: managed-agents-2026-04-01' \
    -H "Authorization: Bearer $ANTHROPIC_API_KEY"
```

Tobias therefore gives his wrapper two string arguments: one for the session, placed after `/v1/sessions/`, and one for the resource, placed after `/resources/`. His application has to keep both IDs available at the moment it performs the deletion.